To reconstruct what an agent did under the openshell-policy quickstart (anthropics/claude-quickstarts), you combine two kinds of record using the session id. Tool calls live only in the session's own event stream, because the quickstart does not write them to its files. Refused connections, capped at 5 MB a session, are kept in `state/denied/`. Each decision, grant, promotion, shrink and stop can be seen by running `make status` or by reading `state/ledger.jsonl`.